If every agent had to pass through the dev team, that bottleneck would limit the pace of the whole company. To show that non-developers could produce production agents, ABC Legal CTO Brandon Fuller ran a test in which participants wrote no software, only configuration and a prompt, while Claude Managed Agents provided the runtime. That division is what made it safe. The participants, who cloned the repository and worked in Claude Code, were the legal document delivery company's steering committee: 15 people from finance, marketing, operations and development, none of them software developers.